Some credentials are files, and a self-hosted Claude Managed Agents server on Docker Compose refers to such a file by its path inside the container. For a key named `gcp-key.json` stored beside `docker-compose.yml`, the variable in `.env` (or the setting that names the file) could hold `/etc/cma-server/gcp-key.json`. The file appears at that path through a mount line, in which the container path follows the first colon:

```yaml
- ./gcp-key.json:/etc/cma-server/gcp-key.json:ro
```

The line belongs in the `x-server-mounts` list of `docker-compose.yml`.